After a build change, a warehouse inventory assistant starts failing with an exception about its JSON library version. A teammate had overridden the Jackson version in the Gradle config. The Anthropic Java SDK uses Jackson for JSON and throws an exception when it detects an incompatible Jackson version at runtime. Overriding the default version in Maven or Gradle config is one way to trigger it.

The first thing to check is the version the build actually uses. The SDK is compatible with Jackson 2.13.4 or higher and depends on 2.19.4 by default.

A developer who is certain that the version is compatible can disable the check using `checkJacksonVersionCompatibility` on `AnthropicOkHttpClient` or on `AnthropicOkHttpClientAsync`. That option carries a risk: with the Jackson version check disabled, there is no guarantee that the SDK works correctly.